Four checks mark sprint work as done: the code has been reviewed and merged, tests are passing, documentation has been updated where that is applicable, and product sign-off has been given. Written as Markdown checkboxes under the heading Definition of Done, these items appear in the sprint plan template of the `/sprint-planning` skill, which Anthropic publishes in the product-management plugin of its anthropics/knowledge-work-plugins repository.